**Expired, replaced or revoked: one status for all three**

A customer's access token in Claude Platform linked billing (beta) can lapse by expiring, can be superseded when your app refreshes the OAuth tokens, or can be revoked. Whichever happened, a Claude API request still using it is rejected with a 401 `authentication_error`. Check whether your app has stored a more recent access token for the customer and send the request with that one; otherwise, perform a refresh.